**Taking inventory before a migration**

Skills, MCP servers, and the agent definition with its model, prompt, and tools can all be marked as kept on a Claude Managed Agents (beta) migration checklist. So can the API key, AWS credentials, or Google Cloud credentials that your application uses. Memory stores are kept too, unless you are on Claude Models on Google Cloud (Anthropic managed) or Claude Platform on AWS, where they don't come along. This is what carries over when you go from a cloud environment to a self-hosted sandbox, the option that runs tools on your own infrastructure.